Working from Claude Chat, Cowork or Claude Code, a user can create automations and AI Agents, run them and manage them without moving to another tool, with each one connected to the apps and data that it requires. This is the claim made in the Claude marketplace listing for the plugin named Make, and the automations in question are Make's.